A nonprofit's operations director, Sam, decides the team no longer needs Claude in Slack. He switches it off, lets the plan run out, and expects the stored data to clear itself.

With Claude Tag, neither step does that. Apart from a retention period for sessions, letting a plan lapse, turning Claude Tag off, or no longer using it doesn't delete anything on its own.

To delete the workspace's data on Anthropic's side, Sam disconnects the workspace or uninstalls the app. On Slack Enterprise Grid, an uninstall doesn't always delete it, so he shouldn't rely on uninstalling alone there.

Slack's own copy is separate. Messages, canvases, files, bookmarks, and pins stay under the workspace's retention settings, and Anthropic can't remove them once the app is uninstalled, so Sam deletes those in Slack.